When a user of the "Ship Your First Managed Agent" workshop asks the SRE agent for a postmortem, an incident report, a write-up to share, or a PDF of what happened, one skill is meant to handle the request. It sets out the way a fictional SRE team produces its postmortem PDF, and its name is postmortem-report. Anthropic publishes it in the GitHub repository anthropics/cwc-workshops as part of that workshop sample, which is not maintained and does not accept contributions.